Lessons at a community swimming pool are booked through an agent that stopped working on Saturday. An administrator resumed it, bookings flowed again, and after the next review the agent was paused once more. The developer suspects that the **Resume** click never saved.

The second pause is expected behavior on a self-hosted Managed Agents server. Risk detection, which reviews agent sessions and flags high-risk ones, has a rule called "Pause agents automatically". Resuming an agent doesn't exempt it from that rule. As long as the agent still meets it, the next check can pause the agent again, so the rule is what the developer should examine.

Only an administrator can resume an agent that risk detection or an administrator paused.